**How does Claude Code know my channel server wants permission prompts forwarded to it?**

Your server has to declare a second experimental capability. In the TypeScript `Server` constructor from `@modelcontextprotocol/sdk`, put `claude/channel/permission` next to the `claude/channel` entry you already have:

```ts
capabilities: {
  experimental: {
    'claude/channel': {},
    'claude/channel/permission': {},  // opt in to permission relay
  },
  tools: {},
},
```

That entry opts the channel in to permission relay, meaning Claude Code sends tool approval prompts to your server so they can be answered remotely. The server must also be opted in with `--channels` or the development flag. Add the capability only for a channel that authenticates senders, since anyone who can reply through it could approve or deny tool calls. Channels are a research preview feature.